Access Transparency on Claude Platform documents `cmek_preserve` events, which record CMEK content preservation. That documentation was expanded on July 10, 2026, with a filter example, an example event payload, and two preservation reason codes, `policy_violation_investigation` and `csae_report`. It also clarified that a preservation event is written in both cases: when a human reviewer initiated the preservation and when an automated safety pipeline did.